A platform engineer wrote a Claude Code script that refuses risky shell commands. It was slow, so he moved it to the background to save time. Now the script still prints its refusal, yet the commands go through anyway.

The change that broke it was `"async": true`. That setting makes a Claude Code command hook an async hook, which runs in the background while Claude keeps working. Async hooks can't block or control Claude's behavior. Response fields like `decision`, `permissionDecision`, and `continue` have no effect, because the action they would have controlled has already completed.

To make the script a gate again, he removes `"async": true`. On most events, a hook without it blocks Claude's execution until it completes, so its decision arrives in time. Background execution belongs to long-running work like test suites, deployments, or external API calls.